Before migrating, the sole backend developer of a sheet-music marketplace sorts his organization-management scripts into two piles: those that will still run after the move to AWS and those that will not. For Claude Platform on AWS, the test is short, because only four groups of Admin API routes are available there:

- Workspace routes, under `/v1/organizations/workspaces`.
- External key routes for encryption keys, under `/v1/organizations/external_keys`.
- Telemetry destination routes, under `/v1/organizations/telemetry_destinations`.
- Usage and Cost Analytics API routes, `/v1/organizations/analytics/usage` and `/v1/organizations/analytics/cost`.

Scripts that stay within these groups can move, provided that their role holds the matching IAM actions, such as `CreateWorkspace`, `ListKeys` or `ListAccountCost`. A script that calls any other Admin API route goes in the second pile, since the gateway denies routes that have no IAM action mapping.